**Deployment name** is a field in the Microsoft Foundry deployment settings for Claude. It starts out as the model ID, can be customized, and is fixed once the deployment exists. API requests put this name in the `model` parameter, so a custom name takes the place of the model ID. With the Python SDK's `AnthropicFoundry` client stored in `client` and a deployment named `my-claude-deployment`:

```python
message = client.messages.create(
    model="my-claude-deployment",
    max_tokens=1024,
    messages=[{"role": "user", "content": "Hello!"}],
)
```